**Which tools cover balances and orders**

Dev, a freelance web developer, is writing himself a note on what Claude can tell him about his own crypto holdings and his open and completed orders. He wants the exact names of the tools involved.

The Revolut X plugin for Claude lists five tools for balances and orders:

```
revx_get_balances
revx_get_active_orders
revx_get_historical_orders
revx_get_order
revx_get_order_fills
```

These line up with the plugin's description in the Claude marketplace, which says it helps Claude look up the signed-in user's exchange balances and working or finished orders, and inspect a single order and its fills. Going by the names, `revx_get_balances` is for balances, `revx_get_active_orders` and `revx_get_historical_orders` are for working and finished orders, `revx_get_order` is for one order, and `revx_get_order_fills` is for its fills. None of them changes an order, because the plugin does not place, replace or cancel orders.